To avoid disrupting established practices or compromising regulatory standards, one maker of Claude-powered life sciences agents integrates with the systems and data warehouses that its clients already have. That company is Bluenote. In Anthropic's customer case study, its CEO and Founder, Fatima Sabar, explains the burden that the agents are meant to lift: "No PhD scientist with 20 years of experience wants to spend half their time on FDA paperwork."